**`inferenceModels` with identity provider sign-in**

`inferenceModels` lists the model IDs for Claude Desktop on 3P. With identity provider sign-in for Amazon Bedrock (Claude Desktop 2.7032.0 or later), where users authenticate to a proxy with an OpenID Connect token, the administrator must fill it in, because the app doesn't discover models with this approach. A `.mobileconfig` entry looks like:

```xml
<key>inferenceModels</key>
<string>["us.anthropic.claude-sonnet-5"]</string>
```